Enterprise Authentication and Identity is a scope area of the MCP Enterprise Interest Group in the Model Context Protocol (MCP) community. It covers enterprise-managed auth patterns: identity provider (IdP) integration through SSO, SAML and OIDC, token lifecycle management, On-Behalf-Of (OBO) token exchange flows, and fine-grained authorization with Rich Authorization Requests. The group gathers requirements on these topics to inform the Authorization Interest Group (Authorization IG) and related SEPs, which are MCP specification proposals. It does not propose auth protocol changes itself.